An estate auction house builds catalog listings by sending Claude every photograph of a lot together with a scanned appraisal booklet. Before sending, the developer's code checks only one thing: whether the request fits the token budget. The model is Claude Opus 4.6 on Amazon Bedrock's `bedrock-runtime` endpoint, whose context window is 1M tokens, so the check nearly always passes. Yet the biggest lots, with dozens of images, still don't fit.

The check is missing a second limit. Amazon Bedrock caps request payloads at 20 MB. That cap is about the size of the request, and a request carrying large documents or many images might reach it while still under the token limit. The developer should measure the payload's size alongside its tokens, and keep each request to 20 MB or less, for example by dividing a large lot's photos across several requests.